**I created a toolRunner in TypeScript. How do I get Claude's answer out of it?**

Await the runner itself. In the Claude TypeScript SDK, the beta tool runner carries out the back-and-forth of tool calls and tool results internally, and awaiting it returns the final assistant message once all of that has settled.

```typescript
const runner = client.beta.messages.toolRunner({
  model: "claude-sonnet-5",
  max_tokens: 1024,
  messages: [
    { role: "user", content: "What's the weather in Denver today and over the next few days?" },
  ],
  tools: [weatherTool, forecastTool], // tools defined with betaZodTool()
});

const finalMessage = await runner;
for (const block of finalMessage.content) {
  if (block.type === "text") console.log(block.text);
}
```

The value in `finalMessage` is the last message rather than an intermediate tool request, so you don't check a stop reason yourself. Loop over its `content` blocks and print those of type `text` to read the answer.